Fatima maintains a help-desk bot for a furniture retailer. Her code finds matching knowledge-base articles and pastes them into the prompt as one long string. When her lookup tool retrieves an assembly manual, she flattens that into plain text too.

Two additions to the Anthropic TypeScript SDK (anthropic-sdk-typescript) replace those workarounds. Version 0.56.0, released on 2025-07-03, added support for Search Result Content Blocks, the block type meant for search results like her matching articles. Version 0.62.0, released on 2025-09-10, added support for documents in tool results, so a tool's reply can carry a document such as the manual.

Version 0.56.0 handles only the first need. To pass both the search hits and the manual in their proper forms, Fatima upgrades to 0.62.0 or later.